**`client.organization.federation.issuers` (Anthropic TypeScript SDK)**

`client.organization.federation.issuers` manages `FederationIssuer` objects in the Anthropic TypeScript SDK, under /v1/organizations/federation_issuers. `create` and `update` send POST, while `retrieve` and `list` send GET. `list` returns a `FederationIssuersPageCursor`, and the other methods return a `FederationIssuer`. Instead of a delete method, the namespace lists `archive`, which sends POST /v1/organizations/federation_issuers/{federation_issuer_id}/archive.

```ts
client.organization.federation.issuers.create({ ...params })
client.organization.federation.issuers.retrieve(federationIssuerID)
client.organization.federation.issuers.update(federationIssuerID, { ...params })
client.organization.federation.issuers.list({ ...params })
client.organization.federation.issuers.archive(federationIssuerID)
```